**Changing standing directions without leaving the conversation**

Midway through a chat, a warehouse supervisor realizes that he always wants quantities in pallets. He would rather not stop and hunt through settings.

In Claude Desktop 20.10192.0 or later on third-party (3P), where sessions run on the device, he can ask Claude in a task or a chat to change **Instructions for Claude**, the text he otherwise edits in **Settings > Your Claude**. Claude shows the proposed change on a card, and the app saves it only when he clicks **Apply**.

This option isn't available in a HIPAA-ready organization on the Enterprise Admin Console. An administrator can also turn it off by adding `mcp__cowork__propose_setting_change` to the `disabledBuiltinTools` configuration key.